**Reading a shared style guide outside the project**

Lena's documentation agent is confined to reading inside the folders it works in. It also needs a style guide kept in a shared folder elsewhere. Her workaround was to add that folder as another place of work, which is more than she intended.

The Claude Agent SDK for TypeScript has a narrower option. Version 0.3.316 added `permissions.blockReadsExemptPaths` to the `Settings` type. It holds paths that `blockReadsOutsideWorkingDirectories`, the setting that blocks reads outside working directories, lets through without making them working directories. Lena can name the style guide's folder there and remove it from the working directories.

Where she sets it matters. `permissions.blockReadsExemptPaths` is read only from `--settings` and from settings that the host sends, the host being the app that drives the session. Placing it anywhere else has no effect, so her app should send it.